**Handling reply mode refusals with and without channel setup**

Error handling for Claude Tag reply mode writes needs two branches. Sending `thread` to a code channel that was already set up and doesn't store that mode, for instance, produces a `400` with no `error_code` to inspect. When a refused request set the Slack channel up at the same time, the `400` does carry a code, and that code is `slack_channel_set_up_settings_refused`. Both cases come from the beta Claude Tag API, available to Claude Enterprise organizations only.